Priya maintains a Python scheduling bot for a dental clinic, built on the Claude API. It worked for days, then crashed with an IndexError on the line that read `response.content[1]`. She had assumed that every reply held a sentence of text first and Claude's request to call her function second.

That assumption is unsafe. Claude doesn't always write text before the tool use block, which is the part of the response that asks for a function call, so position 1 may not exist at all. The fix is to look the block up by its type:

```python
tool_use = next(b for b in response.content if b.type == "tool_use")
```

This line walks through `response.content` and returns the first block whose `type` is `"tool_use"`, wherever it sits. Priya's bot now finds the request whether or not any text comes ahead of it.